C2PA Content Credentials (signed manifests in file metadata) apply to certain media formats that Claude produces in the code execution sandbox and that you download through the Files API on the Claude API. Supported formats include PNG, JPEG, GIF, WebP, TIFF, HEIC, AVIF, SVG, MP4, MOV, MP3, WAV, FLAC, and M4A. Text files, PDFs, and office documents go unsigned, since those formats aren't supported for signing. Files that you upload yourself are stored as-is, and they keep whatever Content Credentials they already have.